**`Claude.ai login expired` and `Claude.ai login was rejected`**

`Claude.ai login expired` and `Claude.ai login was rejected` are two causes that Claude Code can name in a `Remote Control disconnected` message. Both mean that claude.ai no longer accepts your saved login token, because the token expired or was revoked. Remote Control renews its connection credentials with that login, so Claude Code stops the connection. The full lines, added in v2.1.225, are:

```text
Remote Control disconnected — Claude.ai login expired — run /login to restore Remote Control
Remote Control disconnected — Claude.ai login expired — run /login, then /remote-control
Remote Control disconnected — Claude.ai login was rejected — run /login, then /remote-control
```